The prompt against overplanning on Claude Fable 5 forbids three habits in one sentence and later carves out an exception. The two relevant lines read:

```text
Do not re-derive facts already established in the conversation, re-litigate a decision the user has already made, or narrate options you will not pursue in user-facing messages.
```

```text
This does not apply to thinking blocks.
```

Established facts stay established, the user's decisions stay made, and discarded options stay out of user-facing messages. Thinking blocks are exempt from all three restrictions.